**Proving a backup works on a live deployment**

*I assumed the only real test of a self-hosted Claude Managed Agents database backup was a maintenance window and a full restore drill. Is there a lighter way?*

There is, and your deployment keeps running throughout. Create a second database named `<database>_restored`, load the backup into it, and delete that database afterward. The backup passes if the load finishes with no error.

Stop at loading, though, and never start a server on the second database. A server there would run the backup's unfinished turns again and call your inference provider and MCP servers. If your deployment uses the Files API, that server could also delete your stored files.